**Deciding in advance what "go", "pivot" and "stop" look like**

To learn whether a project's three riskiest assumptions hold, a researcher needs for each one an experiment with defined outcomes. That means stating the exact question, choosing the most direct test even when it is crude, naming the result that signals "go" and the result that signals "pivot" or "stop", and noting how soon the test can run and what resources it needs. Claude is instructed to help with this work in Go/No-Go Experiment Design, which is Phase 6 of the risk assessment skill in Anthropic's Bio-Research plugin.